**Recurring runs follow the same attachment rule**

Every Monday, a marketing analyst's agent should summarize campaign numbers on the company's own server. The developer knows that ordinary sessions there can't carry attached files and hopes a scheduled run is treated differently, so she plans to attach the CSV to the schedule.

It isn't treated differently. In Claude Managed Agents (beta), scheduled deployments that target a self-hosted environment follow the same resource rule as sessions. Only `memory_store` resources are supported, while `file` and `github_repository` resources are not. For sessions, including either unsupported type produces a 400 error.

To give a self-hosted session its own input files, she stages the files for the session rather than listing them as resources. A memory store can still be part of the setup.